**Q: Brand Voice plugin: is tone just one slider from formal to casual?**

No, formality is only one of three settings. The brand-voice-enforcement skill in Brand Voice, a Tribe AI plugin for Claude Cowork, adjusts tone along three independent dimensions. Formality is how formal or casual the language is. Energy is how much enthusiasm, urgency or dynamism the content conveys. Technical depth is how much domain expertise or technical detail it includes. The skill's Tone-by-Context Matrix is a table that combines the three for each content type. A demo or presentation, for instance, is set at Medium-High formality, High energy and High technical depth.